**Q: Does SDK compaction just trim the oldest few messages? I'd like real numbers on what's left afterward.**

It replaces the whole history with a summary rather than trimming it. In the example run of the Claude Cookbook's compaction tutorial (November 24, 2025), a support-ticket agent used the Anthropic Python SDK tool runner with `compaction_control` enabled and `context_token_threshold` set to 5000.

Compaction fired after turn 16, which had 4,934 input tokens. The conversation went from 31 messages to 1 message containing the `<summary>`, which recorded two completed tickets, a third in progress and the next steps. Turn 17 then sent 1,774 input tokens. Those figures describe that one run of SDK-based compaction, and server-side compaction is the recommended option for Opus 4.6.